The webinar "Claude for Financial Services: Putting agents to work," from Anthropic, includes a working demo of Claude agents. The demo covers representative financial services workflows of two kinds, deal-side and operations. Each is run end to end, using the documents and data that those workflows actually use. The webinar is offered on demand, and the demo is one of the items Anthropic lists among what viewers will learn.